Entries in `builtinBrowserAllowedDomains`, the list of sites Claude may use in the built-in browser of Claude Desktop on 3P (third-party deployments) under the `block` policy, are written like the plain entries of `allowedEgressHosts`, with two differences. First, `example.com` matches `www.example.com` too, though no other subdomain. Second, three kinds of entry are ignored: `*`, `$packageManagers`, and a wildcard on a public suffix, such as `*.co.uk`. In the example below, only the first entry has an effect.

```json
{ "builtinBrowserAllowedDomains": ["example.com", "*.co.uk", "*"] }
```